**The closure of the Claude Science desktop app**

Claude Science was once offered as a standalone desktop application. That app has closed, and Claude Science is now in Claude.

The end of access did not fall on one day for everyone. It depended on the plan attached to the account:

| Plan | Access to the desktop app ended |
|---|---|
| Pro | December 16, 2026 |
| Max | December 16, 2026 |
| Ultra | December 16, 2026 |
| Team | December 16, 2026 |
| Enterprise | January 8, 2027 |

Four of the five plans shared the December date, and Enterprise alone ran into January.

Two statements about saved work hold together, and either one is misleading without the other. Work that a person saved in the Claude Science desktop app won't be deleted because of the closure. It also won't move to Claude automatically. It has to be added to Claude, and the address for doing so is claude.ai/move-claude-science. A researcher who opens Claude and expects earlier Claude Science work to have arrived without that step has the wrong picture, and so does one who assumes the work was erased when access ended.